**The `workflows` block with `enabled: false`**

Placed in the YAML settings file of a self-hosted Claude Managed Agents server, this block turns off dynamic workflows, the beta feature in which an agent-written script starts many agents in the background:

```yaml
workflows:
  enabled: false
```

It belongs in the settings file and not in `.env`, and you must apply the change after adding it. The block doesn't stop runs that are already open. Those continue until they finish or until you end each one.